Deepa coordinates volunteers at a food bank. A small app built on Claude Platform drafts her answers to volunteers' notes, and to steer the tone she pasted in a list of her best past replies, with nothing showing what each one was answering.

What she is building is a set of prompt examples, and each example has two parts: a message that Claude might need to answer, and the reply she'd want back. For a shop answering reviews, that means a customer's review followed by the reply that was posted. For Deepa, it means a volunteer's note followed by her response:

```text
<example>
Note: Can I swap my Saturday shift for Sunday?

Sure, Sunday works. See you at nine.
Deepa
</example>
```

The `<example>` tags mark where the pair starts and ends. She goes back through her list and restores the original note above each reply.